`System` is the field of `anthropic.MessageNewParams` that carries the system prompt in the Anthropic Go SDK for the Claude API. Its value is a slice of text blocks, `[]anthropic.TextBlockParam`, and each block has a `Text` field. In this example, `messages` is an existing `[]anthropic.MessageParam`:

```go
message, err := client.Messages.New(context.TODO(), anthropic.MessageNewParams{
	Model:     anthropic.ModelClaudeOpus5_6,
	MaxTokens: 1024,
	System: []anthropic.TextBlockParam{
		{Text: "Be very serious at all times."},
	},
	Messages: messages,
})
```